A relationship manager forwards a stack of attachments that a client sent ahead of a quarterly review. A junior developer maintaining the firm's briefing automation asks which component will open them, and whether that component could change files or query the CRM afterwards.

In the Meeting Prep Agent managed-agent template in Anthropic's anthropics/financial-services repository, client-provided documents and inbound emails count as untrusted, and the `news-reader` tier is the one that touches them. Its toolset is `Read` and `Grep` only, and it has no connectors. It therefore has no `Write` or `Edit` tool, which belong to `pack-writer`, and no CRM or CapIQ connection, which belong to `profiler`. The developer can tell the manager that the tier reading those attachments can read and search, and has no other tools.